Domain list validation in Claude Managed Agents checks the `allowed_domains` and `blocked_domains` lists of `web_search` and `web_fetch` when the configuration is submitted. It runs on agent create and agent update. It also runs on session create and session update requests that supply `tools`. A list that violates the domain list rules, for example by being empty or by repeating a domain, makes the request return a 400 `invalid_request_error`.